**Q: Tenant admin here. Can I change who holds Primary Owner in one of our Claude for Government organizations?**

You can, provided the organization doesn't manage its own billing account. Claude for Government release 2026.09.29.1 gave tenant administrators the ability to grant the Primary Owner role and to remove it in such organizations. The ability that release added was limited to that case, so first find out whether the organization in question manages its own billing account. If it doesn't, both granting and removing the role are open to you as a tenant administrator.